Some services at a translation agency are pinned to older models: the quoting bot uses `claude-sonnet-4-6` and the file sorter uses `claude-haiku-4-5-20251001`. A developer wants to add on-demand function lookup everywhere and fears it forces an upgrade first.

No upgrade is required for those two. Claude Platform's tool search tool, which loads tool definitions only when Claude discovers them, lists both as supported. Other earlier models on the list include `claude-opus-4-8` and `claude-opus-4-5-20251101`. Should the agency move forward later, `claude-fable-5-2`, `claude-mythos-5-2`, `claude-opus-5-6`, `claude-sonnet-5-6` and `claude-haiku-5-5` are supported too. The general rule is Claude 4.5 and later, for both the regex and BM25 variants.

Each service adds a search entry to its `tools` list, for example:

```json
{"type": "tool_search_tool_bm25_20251119", "name": "tool_search_tool_bm25"}
```

It then sets `defer_loading: true` on the tools that shouldn't load up front.